**C# here. Are `Scope` and `AudTenant` free-text strings on a WAG credential, or do they have a format?**

Each has a format. They are the C# SDK names for `scope` and `aud_tenant` on a `wag` credential, which Claude Managed Agents uses for workload authorization grants (beta, by request). The Go SDK uses the same two names.

`Scope` holds OAuth scope values separated by spaces, such as `tickets:read`. Scopes that Anthropic reserves are excluded, so those can't be requested.

`AudTenant` identifies your account on the authorization server. It takes printable ASCII characters and no spaces. An identifier like `acme-prod` qualifies, while `acme prod` fails because of the space and `café-prod` fails because of the accented letter. Both fields are optional, and the MCP server's own documentation tells you which ones to set.